**Q: If a new directive in my Claude API system prompt reduces wasted work, isn't the whole reduction profit?**

Only what remains after paying for the directive. A standing directive rides along with every request, so its tokens are billed every time, and the edit has to net positive against that mass. Price those tokens at the real cache-adjusted rate, meaning what you pay given how often they are read from the prompt cache. The price of a cache read differs by model, so use the rate for the model you run. Subtract that per-request charge from the measured saving. One measured 650-character directive changed behavior as predicted and still only tied on cost, so the subtraction can erase the gain.